Moving participants from a waiting room to the main session, along with browser/CSP edge cases, is flagged as an area of field pitfalls for custom flows built on the Zoom Video SDK for Web. Step 9 of the "Video SDK Web 5-Minute Preflight Runbook", part of the Zoom plugin for Claude, sends developers elsewhere for these cases. It names the file `troubleshooting/common-issues.md` and, inside it, the part titled "Real-World Integration Pitfalls (Custom Waiting Room Flows)".